The **Access bundle** list is the last choice in Claude Tag's **Connect a Google Cloud identity** dialog. The admin picks a bundle, or creates one by clicking **New bundle** if it's shown, entering a **Bundle name**, and clicking **Create bundle**. Clicking **Connect identity** then creates a connection in that bundle. Claude uses the identity in the channels where the bundle applies, within the limits for channels with guests and Slack Connect channels. A bundle created in this dialog applies nowhere until the admin chooses places for it.